A URL pattern lets one Anthropic Directory listing cover an MCP server whose address differs for each tenant, for example:

```text
{tenant}.mcp.example.com
```

The developer submits a single directory listing with the pattern. When users connect the connector in Claude, each of them enters their own URL. Publication has a condition: a listing with a URL pattern can go live only once it has the **Verified** label. Choosing a pattern also limits the server's authentication options, and Claude doesn't transfer files for such a listing.